**What Claude supplies for each call inside a batch**

Two pieces of information identify a call when Claude groups tool calls through a batch tool, a tool that invokes other tools: which tool to run and what to pass to it. The first goes in a string field `name`, the second in a string field `arguments`, and neither may be omitted.

```json
"required": ["name", "arguments"]
```

These pairs are collected in an array that the tool's input schema also marks as mandatory.

```json
"required": ["invocations"]
```

In the "Claude with Amazon Bedrock" course, that array is the `invocations` property of `batch_tool`.